To mark cleanup tickets as done, a helpdesk technician named Kofi built a check that waits for a log entry after each record of Claude's Slack work is removed. Some tickets stay open forever because no entry shows up.

The check relies on something that isn't guaranteed. When a Claude Tag session, the stored record of Claude's work in Slack, is deleted through the Compliance API, the deletion can appear in the organization's audit log as a `ccr_session_deleted` activity. If Kofi doesn't find one, the session can still have been deleted. The confirmation to use is the delete request's own response: a `200` confirms that the session is deleted. The audit log is read through the Compliance API, and session deletion needs the Enterprise plan with that API enabled, using an endpoint that is in beta.